**How Desktop starts a local scheduled task**

Local scheduled tasks in Claude Code Desktop run on your own machine. While the app is open, Desktop checks the schedule once every minute. When it finds that a task is due, it starts a fresh session for the run. That session is independent of any manual sessions you happen to have open at the time.